A logistics startup tried a sample multiagent script on a laptop, liked the reviews it produced, and now wants it analyzing routing code every night. The engineer in charge needs a list of what is missing.

The script is Claude Platform's orchestration mode example, an agent on the Claude API that delegates substantive tasks to parallel subagents. It is small on purpose. A harness for real workloads would typically gain three things:

* **Sandboxed orchestration scripts:** the model writes a short program, executed in an isolated interpreter, in place of a flat list of subtasks.
* **Durable journaling:** the local JSON file gives way to a store that outlasts process restarts and handles concurrent writers on different machines.
* **Budget enforcement:** subagent launches are counted for the entire session against a hard cap.

The example's bash tool also has no sandbox, so one must be added before any use beyond local experimentation.